The customer-inquiry-intake skill, part of Anthropic's Claude for Manufacturing plugin, warns against merging missing fields and ambiguous fields into a single list. Missing fields are those nobody stated, and ambiguous fields are those where two sources disagree. The reason given is practical: an estimator handed one combined list has to re-sort it before doing anything, and that sorting is the work the intake was meant to remove.